**What to delete to remove a chat's files**

Clearing a Chat conversation's transcript, session audit log, attachments (`uploads/`), and Claude-created files (`outputs/`) from a device running Claude Desktop on third-party (3P) means deleting two things. One is the conversation's working directory, which holds those four items. The other is the session state file that records the conversation, kept under `local-agent-mode-sessions/`. Tasks use this same storage arrangement.